A school district's homework platform has an agent that writes nightly class summaries for teachers. Over winter break nobody wants the summaries, but the job must come back in January, and staff may want an occasional one-off summary in between. The developer considers tearing the job down and rebuilding it later.

The job is a scheduled deployment in Claude Managed Agents (beta), meaning an agent run on a recurring cron schedule, and such a deployment can be paused:

```
POST /v1/deployments/{deployment_id}/pause
anthropic-beta: managed-agents-2026-04-01
```

This operation, PauseDeployment, suppresses the scheduled triggers. It is reversible, so the unpause endpoint brings the schedule back when term begins. Manual runs are still allowed while the deployment is paused, which covers the one-off summaries. The Python and TypeScript SDK method is `client.beta.deployments.pause`.